**Q: Claude Code seems to be skipping the inline MCP servers in my project's agent file. How do I confirm it's a trust issue and find which path it wants?**

Look in the debug log. For an agent file from a project's `.claude/agents/` directory or an `--add-dir` directory's `.claude/agents/`, Claude Code skips all of that file's inline servers until the folder it came from is trusted. While skipping them, it logs the exact key that applies in `~/.claude.json`, in this form:

```text
projects["<path>"].hasTrustDialogAccepted
```

The logged key has the real folder path filled in. This check arrived in v2.1.238; earlier versions loaded these servers without checking trust.